**`codeSessionRetentionDays` after Code is turned off**

`codeSessionRetentionDays` is the Claude Desktop on third-party (3P) key that has the app delete Code sessions and their conversations after a period without activity. It keeps working when an administrator turns off Code by setting `isClaudeCodeForDesktopEnabled` to `false`. Turning off Code deletes nothing by itself: the sessions and conversations stay on users' devices, and the app removes inactive ones if the retention key is set.